**Q: Our agents are built on LangChain and crewAI, not Anthropic's SDK. The You.com Agent Skills plugin still has guided setup for those, right?**

Yes, both frameworks are covered. The You.com Agent Skills plugin, listed in the Claude plugin marketplace, provides guided integrations for eight targets: LangChain, crewAI, the Vercel AI SDK, the Claude Agent SDK, the OpenAI Agents SDK, Microsoft Teams.ai, a direct REST API, and a bash CLI. A team on LangChain or crewAI can follow the guided integration for its framework, and the list also includes the direct REST API and bash CLI routes for working without one of the named SDKs or frameworks.